Manual compaction is the pattern that the November 24, 2025 Claude Cookbook gives for a Python chat loop that calls Claude without tools. It has four steps. The application tracks token usage after each turn. When usage exceeds a chosen threshold, it requests a summary. It replaces the conversation history with that summary. It then continues the conversation using the compressed context. The manual route is needed because the Anthropic Python SDK's `compaction_control` parameter works with `tool_runner` for tool-based agents. For Opus 4.6, server-side compaction is recommended and manages context automatically.